An HVAC (heating, ventilation and air conditioning) company's ad account in October is a different account from the one it was during a July heat wave. To allow for seasonal swings like this, Claude is told to set ad results against the same weeks of the previous year where that history is available, and to state that it is missing where it is not. The instruction comes from the ad-manager skill in Anthropic's Small Business plugin, whose diagnostics reference says owners underestimate how much seasonality matters.